**Why the selection stops at No**

On most permission prompts, holding or repeating an arrow key no longer wraps the selection around; it comes to rest at No. A number higher than the last answer's leads to the same place, moving the selection to No. Both behaviors come from a change in version 2.1.327 of Claude Code, Anthropic's agentic coding tool.